**Scanning `response.content` for every tool request (Claude API, Python)**

`response.content` is the list of blocks in a reply from `client.messages.create` in the Anthropic Python SDK. A block whose `type` is `"tool_use"` is a request to run one of your tools, and a single reply can contain several of them. `claude-opus-5-6` might return such a reply when the calls it needs are independent of each other. To support parallel calls, visit every block, execute each tool request, and send all the outputs back in one user message.

```python
tool_results = []
for block in response.content:
    if block.type == "tool_use":
        result = run_tool(block.name, block.input)  # your own tool code
        tool_results.append({
            "type": "tool_result",
            "tool_use_id": block.id,
            "content": json.dumps(result),
        })

messages.append({"role": "assistant", "content": response.content})
messages.append({"role": "user", "content": tool_results})
```